**Every tool group shows 0 tokens on Amazon Bedrock**

A token breakdown in which all tool groups read 0 is a known symptom of older Claude Code versions on Amazon Bedrock. The zeros came from a refused request: to produce the output of `/context`, Claude Code passed its tool schemas to Bedrock's count-tokens API, and those schemas included fields the API would not take. The affected versions are those released before v2.1.196. To get working counts, move Claude Code to v2.1.196 or later.